A warning about an outdated Claude Code installation, shown by the Claude Agent SDK for Python when the installed version is below 2.0.0, comes from validation introduced in release 0.1.1. Its purpose was to head off compatibility problems, and the feature is the minimum Claude Code version check. Release 0.1.1 also brought permission results in line with the latest control protocol by updating the `PermissionResult` types.